**Q: If I search the Learning Commons Knowledge Graph for `2.OA`, I only get the one record with exactly that code, correct?**

No, you get more than that. As described in Anthropic's `k12-lesson-differentiation` skill, a code search with the Learning Commons Knowledge Graph tool `find_standard_statement` is a prefix match. It returns the code itself and everything beneath it.

```
find_standard_statement(code=<code>, academicSubject="<subject>")
```

A parent code such as `2.OA` therefore returns `2.OA` plus all `2.OA.*` standards. A leaf code, one with nothing beneath it, returns a single result: searching `3.NF.A.1` gives just that standard. The skill uses this form of search when a code is named in the teacher's source lesson or given by the teacher.